Keeping both the prompt cache and the earlier thinking intact through a long Claude API conversation means not handing it to another model partway. A router that makes such a handoff restarts the cache and, for many model pairs, discards the first model's thinking. The need behind the router, handling easy turns differently from hard ones, is better met by staying on the same Claude model and changing the effort level within the conversation.